# Screenshot and zoom in the Claude Messages API computer toolset: a comparison

The computer toolset of the Claude Messages API has two member tools that capture what is on a screen. Both appear as `tool_use` blocks with `toolset_name: "computer"`, and the `name` field tells them apart.

| | `screenshot` | `zoom` |
|---|---|---|
| Block type | `ComputerScreenshotToolUseBlock` | `ComputerZoomToolUseBlock` |
| Input type | `ComputerScreenshotInput` | `ComputerZoomInput` |
| What it captures | The screen | A rectangular region |
| `name` | `"screenshot"` | `"zoom"` |

The `screenshot` action takes a screenshot of the screen. The `zoom` action narrows the capture to a rectangle and scales the crop up to fill the image budget, so that fine details become legible.

A `zoom` call describes its rectangle with `region`, an array of exactly four numbers in the order (x0, y0, x1, y1). The schema sets both `minItems` and `maxItems` to 4. These coordinates belong to the full-screenshot space. They are not physical display pixels. An illustrative `zoom` input:

```json
{
  "region": [100, 200, 400, 350]
}
```

Here x0 is 100, y0 is 200, x1 is 400 and y1 is 350, all measured in the frame of a full screenshot.

The two names also serve as configuration keys. `ComputerToolsetConfigs`, the per-member configuration object for `computer_toolset_20260801`, has one optional field for each member tool, keyed by the same name that the member's `tool_use` blocks carry. Overrides for `screenshot` are described by `ComputerScreenshotConfig`, and overrides for `zoom` by `ComputerZoomConfig`.